A week after changing the recipe of a popular snack, Amara, the brand's PR specialist, has to tell her leadership whether customers are pleased or annoyed, and which subjects are behind either mood.

With the Brand24 app added to Claude, she can ask: "What's the current sentiment around my brand?" Sentiment here means how people feel about the brand in online conversations. According to the Brand24 listing in the Claude marketplace, this question lets a user instantly understand those feelings and identify the topics driving positive or negative conversations. The described result therefore has two parts, the overall feeling and the subjects behind it, which match the two things Amara has been asked for. The answer is based on her Brand24 data, so she doesn't have to analyze the mentions by hand.